The coordinator of a food bank pastes the day's agenda into the chat by hand before asking the assistant to add a volunteer briefing. The assistant can write to the calendar but has no way to look at it.

Tool use on the Claude Messages API gives an agent another capability through one more definition in the same `tools` array. Every definition has a `name`, a `description` and an `input_schema` (a JSON Schema for the arguments). Placing `list_calendar_events` beside `create_calendar_event` lets Claude, such as `claude-opus-5-6`, check the existing schedule before it creates anything. In Python:

```python
tools.append({
    "name": "list_calendar_events",
    "description": "List all calendar events on a given date.",
    "input_schema": {
        "type": "object",
        "properties": {"date": {"type": "string", "format": "date"}},
        "required": ["date"],
    },
})
```

Its only argument, `date`, is a required string in `date` format.